Reach, saves, shares and creative structure are the four things that one skill in Instagram Insights – Automations.app evaluates for Instagram carousels. This Claude marketplace plugin offers nine read-only skills that work from authorized exports or from data already available in the user's host, and the one devoted to carousel evaluation is called `instagram-carousel-performance`.